Endform is a service for teams that already have a Playwright test suite. It takes that existing suite and runs the tests in parallel, and its listing in the Claude plugin marketplace says this can be up to 10x faster. That figure is an upper bound claimed in the listing, so it describes the best case. Beyond speed, the listing also says Endform helps a team keep the suite healthy as it grows.